An IT lead at an engineering consultancy wants to pilot a company-held Azure key with just the design department, then give other departments their own keys. The company uses Claude Enterprise through claude.ai.

On Claude Enterprise, customer-managed encryption keys (CMEK) apply to the whole organization, and only one key can be added. A department-only pilot inside the main organization isn't possible, and neither is one key per department. Adding the key also turns off or changes some features for every user, and it can't be undone.

The way to try CMEK first is to use a separate organization and add an Azure Key Vault key there. Before adding a key to the main organization, the Owner or Primary Owner should know which features turn off or change, and afterward tell users about them. Claude Platform differs: there, a key is attached to a workspace.